One hour after last use is the latest point at which the Claude Messages API deletes a conversation that it has been keeping for an application. The number to design around is much shorter: expect expiry 5 minutes after the most recent response that the API stored. Both figures describe message threads, the best-effort beta feature that lets follow-up requests include just the new messages. An application with long pauses between turns depends on its own saved copy of the full history.